**If I dictate to Claude on Android, does it answer out loud?**

New here. I want to speak my question while walking but read the answer quietly afterward. What actually happens to what I say?

**Answer:** Dictation suits that well, because the reply is written. In both Claude for Android and Claude for iOS, dictation turns your speech into text, so what you send is a written prompt. The dictated prompt automatically shows up as text in the chat window, and Claude responds in text format. Speech is only the input method. If you ever want Claude to talk back, that is a separate feature called voice mode, which is a full spoken conversation. Dictation works on every Claude plan, and its support for languages other than English is in beta.